**Do not copy the GitHub path into `composer require`**

A developer who first meets Anthropic's PHP library on GitHub, at `https://github.com/anthropics/anthropic-sdk-php`, might assume that the repository path doubles as the package name. It does not. Packagist lists the Anthropic PHP SDK under a shorter name, visible in its address `https://packagist.org/packages/anthropic-ai/sdk`. The string to hand to Composer when adding Claude API access to a project is `anthropic-ai/sdk`.